**Components of the "Claude with Amazon Bedrock" CLI chatbot**

The CLI chatbot project in the Claude Academy course "Claude with Amazon Bedrock" is built on the Model Context Protocol (MCP) and consists of three main components working together:

- The MCP client handles user interaction and the chat interface.
- The MCP server provides tools for document operations.
- Document storage is an in-memory collection of various file types.